Reusing an existing JSON schema for a Claude API tool calls for one check when schema enforcement is wanted. The format is the standard JSON Schema format, so the syntax carries over, but enforcement supports only a subset of JSON Schema. The schema should be compared against the platform's JSON Schema limitations before it goes into `input_schema`. Those limits apply to strict tool use, meaning tools defined with `strict: true`.